Tomás maintains a small open-source plotting library in his spare time. He wants Claude to answer contributors who ask for help in comments, and he also wants an unattended job, and he is hunting for the setting that switches between the two behaviors.

With Claude Code Action, the GitHub action in anthropics/claude-code-action, he does not need one. Automatic mode detection picks the execution mode from the workflow context, which removes manual mode configuration. There are two modes. Interactive Mode, also called tag mode, covers the conversational case. Automation Mode, also called agent mode, covers the unattended job.

Tomás writes each workflow for its purpose, supplying a `prompt` input for the unattended job and leaving it out for the comment replies, and the action infers the mode. The feature is described in docs/experimental.md, which calls experimental features unstable, unsupported for production use, and liable to change or removal.